# Worked example: moving a scheduled reporting agent to self-hosted Claude Managed Agents

A team has an agent on hosted Claude Managed Agents that builds a report on a schedule. It pulls figures through an MCP server, calls a custom search tool, keeps notes in a memory store, and runs under a session budget. Here is what the team checks when it moves the agent to its own server.

**Schedule.** Scheduled deployments carry extra limits on a self-hosted server. The team checks what a scheduled deployment can use, and when runs are late or skipped.

**Memory.** The server starts empty, so the memory store is created again. Because the team's own workers sync memory stores, the workers are prepared as they would be for memory stores in self-hosted sandboxes.

**Budget.** The budget's amount is in cents, so "500" means $5. Spending is counted at the server's prices, which start as Anthropic's list prices as of the installed release. The team wants running time to count against the budget, so it sets its own prices. Using a budget with its own model ID would have required the same step.

**Custom tool.** The tool used to return everything it found. Long text in a custom tool result is silently cut, and large documents or search results can end the session, so the tool now returns only what the report needs, well within the model's context window.

**MCP.** During a test, the MCP tools go missing after a failed connection. Some failed connections aren't retried, so the team tries a new session to get the tools back.